**Q: We're turning on unified Claude, but one team has to keep running Cowork on their own machines. How do I exempt them?**

Use custom roles. For each member who should stay on Cowork (local mode), which means local Cowork sessions in Claude Desktop, set their role to **Custom**. Then make sure that every custom role they have includes Cowork and leaves out **Chat and Cowork unified**. Check all of the member's custom roles, not only one of them.

Watch for roles that grant capabilities broadly: a role on **All capabilities** or **All generally available** includes **Chat and Cowork unified**. Also, when an Owner turns on the **Chat and Cowork unified** toggle, the role list that opens selects the custom roles that can have it, so the Owner clears this team's roles before confirming.